# Worked example: opening an arXiv paper with the PDF Viewer plugin

A researcher has found a paper on arXiv and wants to look through it on screen with Claude. They use the PDF Viewer plugin from Anthropic's knowledge-work-plugins repository on GitHub, whose `/pdf-viewer:open` command displays a PDF in a live viewer.

**Step 1: the link.** The researcher has only the paper's abstract address, which has the form `arxiv.org/abs/...`. They pass it to `/pdf-viewer:open` as it is. No search for a separate PDF address is needed, because an arXiv abstract link of this form is converted to the PDF URL automatically.

**Step 2: the tool call.** Since a URL was provided, the command's instructions have Claude call `display_pdf` with it. Had the researcher typed the command with no path, the instructions would have had Claude call `list_pdfs` first and show the available documents.

**Step 3: the follow-up offer.** Once the PDF is displayed, Claude is told to suggest next steps that fit the type of document. For an academic paper, the command's wording is: "Shall I walk through and annotate the key findings?"

A different document would bring a different offer. For a contract or report, the suggested question is "Want me to highlight key sections or add review notes?" For a form, it is "This has fillable fields — shall I help you fill it?"